# How to add a file download to a Claude Code artifact

An artifact is an interactive page that Claude Code publishes to claude.ai, available on Pro, Max, Ultra, Team, and Enterprise plans. It can hand viewers a file that the page generates, for example a table exported as CSV or a chart saved as PNG.

**1. Ask for the control and name the format.**

```text
Add a button that downloads this table as a CSV file.
```

The button, or another kind of control, uses the downloads capability that claude.ai gives artifacts. Claude declares that capability as part of publishing.

**2. Replace any buttons that start their own download.** The artifact viewer on claude.ai blocks every download that the page starts by itself, and this includes links pointing at `data:` or `blob:` URLs. For a page whose download buttons were built that way, ask Claude to rebuild them with the downloads capability.

**3. Check that your audience can save the file.** Access depends on how each person reaches the page:

- Colleagues in your Team or Enterprise organization can save files from most artifacts you share with them. The **Viewer** role is enough in those cases.
- When a person with the **Viewer** role can't save a file, open the share dialog and try a higher role, such as **Commenter**.
- People outside your organization who have only a public link can't use the download control on your page.